Granting or refusing a particular API call on Claude Platform on AWS comes down to allowing or denying one IAM action, because each route is mapped to one. Sending a message with `POST /v1/messages`, for instance, is authorized by `aws-external-anthropic:CreateInference`. For access patterns that come up often, an administrator can use one of the available managed policies. All of these actions carry the same AWS IAM service prefix, `aws-external-anthropic`.